**Removing a pending organization invite with Anthropic's API**

When an invitation to join an organization is still pending and needs to be removed, Anthropic's beta organization API handles it with a `DELETE` request. The client puts the ID of the invite in place of `{invite_id}` at the end of the Invites path. Among the four Invites operations, this one carries the name Delete Invite.

```
DELETE /v1/organizations/invites/{invite_id}
```